**Q: I have the impression that Anthropic's dpa-review skill isn't satisfied by stock phrases like "appropriate technical and organizational measures" or "without undue delay." True?**

True. The dpa-review skill in the privacy-legal plugin of the claude-for-legal repository treats both as common fights in a Data Processing Agreement (DPA). On security measures, it looks for an annex that references specific controls or standards, and it calls "appropriate technical and organizational measures" with no annex an empty promise. On breach notification, it looks for two defined items: the trigger that starts the clock ("discovery" vs "confirmation") and the timeline. The skill describes "without undue delay" as vague and lists timeline tightness and the clock trigger as the other usual disputes.